A market research agent built on the Claude API sometimes digs through leads for too long. The developer's fix is an outside counter that kills the run at a limit, which leaves half-written reports because the model never knew a limit existed.

Task budgets on Claude Platform suit this case. A task budget is one that the model sees and paces itself to, which is what the external counter lacks. The feature works on supported models only and uses a beta header, so the developer must confirm the agent's model and add that header to requests.

Two more details shape the design: what the budget counts, and what happens when it runs out. Those, along with the model list and the header, are given at:

```
https://platform.claude.com/docs/en/build-with-claude/task-budgets.md
```